**Q: Our script calls the Claude for Government API directly. How do I tell in code that the network's tenant allowlist blocked it?**

Check for HTTP status 403 together with the error code `tenant_restriction_violation`. The accompanying message is `Access restricted by network policy. Contact your IT administrator.` Claude for Government sends this response when the request carries an `Anthropic-Allowed-Tenant-Ids` header, which a network proxy injects to name the permitted tenants, and the tenant your call authenticates as is not among them. Keep it separate from HTTP 400 with `tenant_restriction_header_invalid`, which means the header itself is malformed and points to a proxy misconfiguration.